Setting guardrails for an entire firm involves deciding which workflows people can use and what approvals must happen before output goes downstream. Anthropic's CIO FAQ for legal teams, in the Claude for legal adoption roadmap, says IT can control both from one place. Per-user installation of plugins, skills, and connectors can be replaced, in Claude Cowork as well as Claude.ai, by provisioning them through admin-managed marketplaces.